`TranscriptionEntry` is the TypeScript interface that describes one caption in the Zoom plugin's React `LiveTranscription` example for the Zoom Video SDK for Web. It has five fields. Three are strings (`displayName`, `text` and `source`), `timestamp` is a number, and `isFinal` is a boolean that separates finished captions from interim ones that are still updating.

```typescript
interface TranscriptionEntry {
  displayName: string;
  text: string;
  timestamp: number;
  isFinal: boolean;
  source: string;
}
```